**Before we add KoalaFix, I'd like to know what it holds on to and for how long. What does it say it retains?**

According to its Claude marketplace listing, KoalaFix, the shared team memory connector, keeps three kinds of data. The first is whatever you and your agents save. The second is the topic of any team search that found nothing, which is held for 14 days with secrets removed. The third is a record of which facts each person was shown, which is held for 90 days. The two time limits are easy to swap: 14 days applies to topics of empty team searches, and 90 days to the facts shown to each person.